Memory-store mount errors are the typical reason that a self-hosted Claude Managed Agents worker fails a work item it has claimed. Such an error is logged only on the worker host, so that host's logs are the place to look. The client sees just a `session.status_idle` event with `requires_action` and no pending call. After the host is fixed, `user.interrupt` re-queues the work. In TypeScript:

```ts
await client.beta.sessions.events.send(session.id, {
  events: [{ type: 'user.interrupt' }],
})
```